**Q: Isn't "semantic tool search" for Claude just keyword matching on tool names and descriptions? Why would I need to preprocess my tools?**

It isn't keyword matching. Semantic tool search, as the Claude Cookbook recipe "Tool search with embeddings" builds it in Python, compares the meaning of text rather than just looking for shared words. Making that comparison possible is the reason for the preprocessing: every tool definition must first be converted into an embedding vector, a list of numbers that captures the definition's semantic meaning.

The recipe creates these vectors for all 8 of its demo tools with SentenceTransformer's all-MiniLM-L6-v2 model before any search runs. A later search request is embedded into the same vector space and compared against the tool vectors, so the match is made on meaning.